**Q: Could our `NO_PROXY` list be the reason one relay hostname bypasses the forward proxy on our Claude Enterprise MCP tunnel? And where does the proxy address go on Helm?**

It could. When the tunnel client's `doctor` output has no `path` line naming the forward proxy for a `relay.anthropic.com` hostname, work through these fixes:

1. Set the forward proxy's address for the tunnel client. On Helm, the address belongs under `tunnel.client.extraEnv`.
2. Delete any `NO_PROXY` entry that matches that hostname.
3. Apply the change to the stack.
4. Run `doctor` again.

You're finished when both `relay.anthropic.com` hostnames have a `path` line naming the proxy and an `auth` line starting with `OK`. Keep the direct route to Anthropic available until then, because a client without the address depends on it.